# The life of a `userConfig` value in a Claude Code plugin

A Claude Code plugin can ask for settings when someone enables it. The author declares them under `userConfig` in the manifest, `.claude-plugin/plugin.json`, and each value then passes through three stages.

**Collection.** A field can be restricted to a fixed list of choices by adding `options`:

```json
{
  "userConfig": {
    "tone": {
      "type": "string",
      "title": "Tone",
      "description": "Voice for generated replies",
      "options": ["neutral", "warm", "formal"],
      "default": "neutral"
    }
  }
}
```

The user now picks one of three tones. This has a compatibility cost: once any field carries `options`, the plugin won't load on Claude Code versions older than v2.1.271.

**Storage.** The destination depends on the field's `sensitive` flag. An ordinary value such as `tone` is written under `pluginConfigs` in the user's `settings.json`. A value marked `"sensitive": true` is placed in Claude Code's credential store instead.

**Use.** Two mechanisms deliver a saved value to the plugin's components.

1. The reference `${user_config.KEY}` is substituted in MCP server config, LSP server config, the `args` of an exec-form hook, and the content of skills and agents. A skill can therefore contain `${user_config.tone}` and receive `warm`. Skills and agents get only non-sensitive values, so a reference to a sensitive field in that content turns into a placeholder.
2. The environment variable `CLAUDE_PLUGIN_OPTION_<KEY>` is exported to hook processes for every option. The key is uppercased, so `tone` arrives as `CLAUDE_PLUGIN_OPTION_TONE`, and a shell-form hook reads `api_token` as `$CLAUDE_PLUGIN_OPTION_API_TOKEN`.